`access.public_client` is a Claude apps gateway audit event that signals the gateway may be reachable from the public internet. It applies while `access_control.allow_cidrs` is empty, and it carries the client IP of the first request per process to arrive from a public address. The event doesn't indicate a block: the gateway serves that request as usual.